**Waiting for a Message Batch, then handling its results**

Because the Message Batches API works asynchronously, a Python script has to wait for a batch to end before reading its output. One way is to retrieve the batch repeatedly with the SDK's `client.beta.messages.batches.retrieve`, sleep between attempts, and pass the ended batch's `id` to a result handler. The Claude Cookbook shows this flow in its October 8, 2024 example, naming the polling helper `monitor_batch` and the handler `process_results`. Below is a condensed form, where `batch_requests` is your list of batch requests.

```python
import time
import anthropic

client = anthropic.Anthropic()
response = client.beta.messages.batches.create(requests=batch_requests)

def monitor_batch(batch_id, polling_interval=5):
    while True:
        batch_update = client.beta.messages.batches.retrieve(batch_id)
        print(f"Status: {batch_update.processing_status}")
        if batch_update.processing_status == "ended":
            return batch_update
        time.sleep(polling_interval)

def process_results(batch_id):
    for result in client.beta.messages.batches.results(batch_id):
        print(f"Status: {result.result.type}")

batch_status = monitor_batch(response.id)
if batch_status.processing_status == "ended":
    process_results(batch_status.id)
```